**Planning question: what release stage are MCP tunnels at on Claude Platform, and is there any sign-up step we should budget time for?**

They're in research preview, and yes, there is a sign-up step. You need to request access before you can try MCP tunnels on Claude Platform, and the form for that is at https://claude.com/form/mcp-tunnels. Put the request ahead of any setup work in your plan, since trying the feature depends on it. The research preview status described here is for Claude Platform; if your organization is on Claude Enterprise, MCP tunnels there are covered separately, under MCP tunnels in Claude Enterprise.